**My coworker pulled my agent file, ran `ant apply`, and the plan said "create" for an agent I'd already made. What went wrong?**

Check whether `claude-lock.json` was committed. That lockfile records the ID of the Claude API resource that each file created, plus the organization and workspace where the resources live. It is how a later `ant apply` run, on a developer's machine or in CI, finds existing resources and updates them instead of creating them again.

Look at where the file was written, too. The first run puts it in the directory that you run the command from, so a run started in a subfolder leaves it there. Run `ant apply` (`ant` CLI 1.30.0 or later) from the repository root, and commit the lockfile along with the resource files.